**Q:** Which fields show how Inference hooks treat uploaded files? Half of mine are missing.

**A:** On the `inference_hooks_config_updated` activity from the Claude Compliance API (`GET /v1/compliance/activities`), the file-validation fields include these, each as configured after the change:

- `validate_file_uploads`: whether Inference hooks validate file uploads.
- `send_file_content`: whether the organization's endpoint gets file content as well as metadata.
- `file_upload_max_bytes`: the size limit of file validation, in bytes.
- `file_upload_verdict_timeout_ms`: the milliseconds a file upload waits for the verdict.

Missing values have two causes. On a save, a field is null or absent when the save left the setting out and it is not available to the organization. On the record written when Inference hooks was turned on, which sets `enabled` to false, each is null or absent unless file validation was on.